Anthropic's Agent SDK Development Plugin is made of three parts. One is a command, `/new-sdk-app`, which creates a new Claude Agent SDK application. The other two are verifier agents, which check an application for correct setup and best practices: `agent-sdk-verifier-py` handles applications written in Python, and `agent-sdk-verifier-ts` handles those written in TypeScript.